**Token metering that comes up short**

A legal-brief drafting service bills its customers by tokens consumed. Its calls use Resumable Messages, the Claude API beta feature that continues a paused turn, with the SDK resuming automatically. The developer first wonders whether to add up several responses per turn, then notices that a few turns report suspiciously small numbers.

For an ordinary turn no adding is needed. When the SDK resumes automatically, `usage` is already the total of the whole turn.

The exception is a turn that more than one model served. In that case `usage` covers only the last model, which can explain the low readings. The complete picture is in `usage.iterations`, which covers all the models that served the turn. The billing code can read `usage` for a single-model turn, and it should read `usage.iterations` whenever several models took part.